**Where the evidence comes from**

Daniel manages research budgets at a medical charity. A scientist has proposed using a Claude marketplace plugin to help decide which potential drug targets to pursue, and Daniel has one question before the meeting: what data does the tool draw on, and what does it do with that data?

The plugin is Open Targets, and its Claude marketplace listing answers both parts. On the data, the listing says that the Open Targets Platform integrates publicly available datasets. On the use of that data, it says the platform integrates them "to build and score target-disease associations," that is, links between a potential drug target and a disease.

The listing gives the purpose as well. It describes the platform as a comprehensive tool that "supports systematic identification and prioritisation of potential therapeutic drug targets." Daniel can report these points as the listing's own description of the platform.